Lena runs endpoint security for a software company. Her Neo Security console shows which AI agents, Model Context Protocol (MCP) servers, and extensions are on each laptop. To learn what a particular employee did in Claude, though, she has to message them and ask.

Neo's integration with the Claude Compliance API adds the missing side. It brings Claude Enterprise conversation content and audit log events into the Neo console, giving her a user-attributed view of how Claude, Claude Code, and Cowork are used. That view sits alongside Neo's endpoint view of AI agents, MCP servers, and extensions.

Lena asks the Primary Owner of the Claude Enterprise organization to enable the Compliance API from Organization settings > API, because Owners see that page but not the toggle. Once an access key exists, she completes the connection with the Neo Security setup guide.